The text inside a `failed` result has three parts in a set order. On the Claude Messages API, this result closes an async tool call (one answered earlier with `status: "running"`) before its work is done. Its `content` opens with whatever identifies the work, continues with output not yet sent, and finishes with a fixed sentence:

```json
{
  "type": "tool_result",
  "tool_use_id": "toolu_01",
  "content": "Job 12: FAILED test_login. This tool call was stopped before it finished. Its outcome is unknown.",
  "status": "failed"
}
```